The stakes of AI rise as models become more capable and take on more complex, autonomous work, and the potential for harm is real. AI adoption is also a business imperative that is "coming whether we want it or not" and will bring real benefits. That two-sided message, addressed to leaders hesitant about the monitoring frontier models require, came in an October 13, 2026 Anthropic interview from Uber's Chief Information Security Officer, Philip Martin.